**If "Verify issuer" passes in the Connect workload wizard, is my Workload Identity Federation setup proven to work?**

Only partly. **Verify issuer** is an optional dry run that happens before the Claude Console creates anything. It confirms that Anthropic can fetch and parse the JWKS (your identity provider's public keys) from the URLs you entered, which catches reachability and configuration mistakes early.

The end-to-end proof comes afterward. Once the wizard has created the issuer, service account, and federation rule, it listens for 15 minutes for a successful token exchange, which you trigger from your workload. If the 15 minutes run out, the three resources remain in place, and you can rerun the test from the federation rule's detail page.